The 3-statement-model skill's SEC filings reference, in Anthropic's anthropics/financial-services repository, includes a table of common currency indicators for reading a 10-K or 10-Q. It pairs $ and USD with the US Dollar, € and EUR with the Euro, £ and GBP with the British Pound, ¥ and JPY with the Japanese Yen, and ¥, CNY and RMB with the Chinese Yuan. CHF marks the Swiss Franc, and CAD or C$ marks the Canadian Dollar. The ¥ symbol appears under both the yen and the yuan.